A paving contractor works for counties, cities and the state highway department, and has never bid on a federal job. He has heard that government contract data can be searched from Claude, and he asks whether it reaches below the federal level.

It does with GovTribe, an integration in the Claude marketplace. GovTribe lists four state and local tools:

```
Search_State_And_Local_Contract_Opportunities
Search_State_And_Local_Contract_Awards
Search_State_And_Local_Contract_IDVs
Search_State_And_Local_Contract_Vehicles
```

Each begins with `Search_State_And_Local_Contract_` and ends with a record type: opportunities, awards, IDVs (indefinite delivery vehicles) or vehicles. These four endings also appear among GovTribe's federal contract tools. The federal set has a fifth, `Search_Federal_Contract_Sub_Awards`, and the list shows no state and local tool for sub-awards. For a contractor hunting for open local work, the opportunities tool is the one whose name fits. He adds GovTribe with the "Add to Claude" button on its listing.